The ad-manager skill in Anthropic's Small Business plugin instructs Claude on what to say when an account has no ad connector. It marks this wording as bad:

```
I can't access your ad account, so I can only do a limited review.
```

Claude is told instead to present the owner's exported file as an equal basis for the work. The good example opens with "No ad connector on this account, so we'll work from your export — same analysis either way."